**Hosting the browser use tool's executor safely**

The executor for the Claude API's browser use tool (`browser_toolset_20260801`) is your code that carries out Claude's calls against a browser. Place it and the browser in a dedicated container or virtual machine with minimal privileges and no access to sensitive filesystems or internal networks. Any tool running alongside needs the same isolation. At the network level, block loopback, link-local, and private address ranges, making an exception only when the task needs them.